Reviewing logs for a writing assistant, an on-call engineer named Luca spots a response where a long unreadable string sits in place of the usual reasoning summary. He suspects corrupted data and starts drafting a bug report.

The string is expected behavior of extended thinking on the Claude API, the feature in which Claude reasons in thinking blocks before answering. Occasionally Claude's internal reasoning is flagged by safety systems. Some or all of the thinking block is then encrypted and comes back as a `redacted_thinking` block, with the encrypted content in its `data` field. The app calls Claude Sonnet 5.5 with the Python SDK, so Luca has the logger label such blocks:

```python
def log_blocks(response):
    for block in response.content:
        if block.type == "redacted_thinking":
            print("[Redacted thinking block]")
        elif block.type == "text":
            print(block.text)
```

The block remains useful: it is decrypted when passed back to the API, so Claude continues without losing context.